**My cleanup script may run twice. Will archiving the same WIF resource again fail? And is it gone once it vanishes from the list?**

A second archive call succeeds. In Anthropic's Admin API, archiving a Workload Identity Federation (WIF) service account, federation issuer or federation rule is idempotent, so archiving something that is already archived is not an error. Your script does not need to check first whether a previous run handled it.

Archiving is also a soft delete. The resource disappears from list results because lists hide archived resources by default. To see archived entries along with the live ones, pass `include_archived=true` on the list request.